What does logging an email thread to an existing HubSpot deal look like when nothing gets in the way? A worked scenario built on invented sample data shows this case, in which the person in the thread is already a contact, only one deal fits, and the activity is recorded without trouble. It is the "happy path" example of the crm-autopilot skill in Anthropic's small-business plugin, stored in the anthropics/knowledge-work-plugins repository at `small-business/skills/crm-autopilot/reference/examples/log-email-happy-path.md`.